**Q: Tabnine gets Claude through Amazon Bedrock, right? Why did that matter to them?**

Yes, Tabnine uses Claude in Amazon Bedrock, and Anthropic's case study on the AI coding assistant calls that access key to Tabnine's choice of Claude. Two reasons are given. First, it enables Tabnine to comply with its customers' security practices. Second, partnering with a trusted infrastructure provider gives customers additional peace of mind, and it lets Tabnine assure them that their data is safe. This fits Tabnine's strict criteria for safeguarding customer data when it evaluates large language models, which the case study describes as a must for users in regulated industries and the EU.